**Update a Telemetry Destination on Google Cloud (Anthropic managed): curl pattern**

Update a Telemetry Destination, a beta operation, modifies an OpenTelemetry destination's settings, state or workspace coverage. Its curl pattern on Google Cloud (Anthropic managed) uses a URL under the Google Cloud project and a Google access token:

```bash
curl https://claude.googleapis.com/v1/projects/$ANTHROPIC_GOOGLE_CLOUD_PROJECT/locations/global/claudeOrganization/invoke/v1/organizations/telemetry_destinations/$DESTINATION_ID \
    -H 'Content-Type: application/json' \
    -H 'anthropic-version: 2026-10-21' \
    -H "Authorization: Bearer $(gcloud auth application-default print-access-token)" \
    -d '{}'
```

Replace `{}` with real content, since the update has to send at least one field.